Whether people get asked to fill in a tag key, such as a cost code, while creating a Claude project shows up in the Compliance API's `GET /v1/compliance/activities` feed on two occasions. One is a change to that setting itself (`action` is `"prompt_on_new_projects_updated"`), and the other is an archived key becoming active again (`action` is `"unarchived"`). In both cases the `claude_project_tag_key_updated` activity can report the state in `prompt_on_new_projects`, which is true when project creators are now prompted. No other action on the activity includes it.